After a colleague adjusts the sandbox gateway, an operator wants to know whether anything will warn her if proposals start being approved without review.

In the openshell-policy reference from anthropics/claude-quickstarts, nothing will. Its architecture document lists the NVIDIA OpenShell gateway's own settings among the things the design does not cover. A gateway-wide policy would bypass the reviewer, and so would this setting:

```
proposal_approval_mode=auto
```

The reviewer is the step that approves, narrows or rejects an agent's proposal for more network access; with `review.mode: claude` it is a Claude reviewer, which runs only after the deterministic gates.

The script `stack/openshell-settings.sh` sets these gateway settings, but nothing in the reference re-checks them later. The operator has to look at the gateway's settings herself after a change to know they still match what the script set.